Before a code-review agent goes live, a security engineer named Dale must sign off on it. The agent uses the Claude Agent SDK, whose `claude` CLI subprocess owns a shell and a working directory. Dale has three questions: where can it connect, which keys can it reach, and how well is it fenced off?

Anthropic's Secure deployment guidance for the Claude Agent SDK matches those questions. It covers network controls, credential management, and isolation hardening.

A container shared by several tenants shows all three concerns. For the network, Dale's team applies per-tenant egress rules at the proxy. For credentials, when tenants supply their own API keys, the team keeps its own credentials out of the container. For isolation, it passes `settingSources: []` in TypeScript or `setting_sources=[]` in Python, sets `CLAUDE_CODE_DISABLE_AUTO_MEMORY=1`, and gives each tenant its own `cwd` and `CLAUDE_CONFIG_DIR`.